**When the gateway does the SigV4 signing**

Some gateways placed between Claude Code and Claude Platform on AWS (Anthropic's API with AWS authentication) sign requests on their own before passing them to AWS. In that arrangement Claude Code should leave its requests unsigned so the gateway can attach the SigV4 headers. Should the gateway also demand its own token, supply it through `ANTHROPIC_AUTH_TOKEN`. The variable that turns off signing in Claude Code is `CLAUDE_CODE_SKIP_ANTHROPIC_AWS_AUTH`, set to `1` next to the gateway's URL:

```bash
export CLAUDE_CODE_USE_ANTHROPIC_AWS=1
export CLAUDE_CODE_SKIP_ANTHROPIC_AWS_AUTH=1
export ANTHROPIC_AWS_WORKSPACE_ID=wrkspc_01ABCDEFGHIJKLMN
export ANTHROPIC_AWS_BASE_URL=https://anthropic-proxy.example.com
```